**Q: AI agents in finance: how many firms, and for what?**

A 2026 NVIDIA survey found that 42% of financial services firms were using or assessing agentic AI. More than half of them (56%) cited knowledge management and retrieval as their top overall use cases for AI agents. Anthropic reports these numbers in the foreword of its guide "Claude for the financial industry," where it describes agentic AI as systems that act on the work instead of only answering questions about it. For comparison, the same survey put the share of firms using or assessing generative AI at 61%.